**Controlling how often Claude Code checks an MCP task**

If a Model Context Protocol (MCP) server gives no interval, Claude Code outside the cloud sends a `tasks/get` status request every 2000 milliseconds. A server can ask for a different gap, and outside cloud sessions and claude.ai chats the request is held to a range of 250 to 30000 milliseconds: `100` is treated as 250, and `60000` as 30000. Each status response is read for a new interval. The optional field that carries it is `pollIntervalMs`, and sending `null` has the same effect there as omitting it.